# Worked example: a $5 repository audit in Python

A developer wants the Claude Agent SDK to audit every service in a repository. Claude may delegate to subagents, which are separate agent instances. The run should have one layer of subagents, five running at most, and a stop once estimated spend reaches $5. The code requires Python SDK v0.2.127 or later, which bundles Claude Code v2.1.219 or later.

```python
import asyncio
from claude_agent_sdk import query, ClaudeAgentOptions, ResultMessage


async def main():
    try:
        async for message in query(
            prompt="Audit every service in this repo for unhandled promise rejections",
            options=ClaudeAgentOptions(
                allowed_tools=["Read", "Grep", "Glob", "Agent"],
                env={
                    "CLAUDE_CODE_MAX_SUBAGENT_SPAWN_DEPTH": "1",
                    "CLAUDE_CODE_MAX_CONCURRENT_SUBAGENTS": "5",
                },
                max_budget_usd=5.0,
            ),
        ):
            if isinstance(message, ResultMessage):
                print(f"{message.subtype}: ${message.total_cost_usd}")
    except Exception as error:
        print(f"Session ended with an error: {error}")


asyncio.run(main())
```

The depth variable normally allows `3` layers under the main agent, and Claude Code blocks the bottom layer from spawning through the Agent tool. With `"1"`, the first layer is the bottom layer, so subagents can't use the Agent tool to spawn others.

`max_budget_usd` is needed because spend is unlimited by default. It counts the call's own spend, including what subagents request.

If the audit finishes under the cap, the loop prints `success` with the estimated cost. If spend hits the cap, Claude Code refuses new subagents with `Budget limit reached` and stops background subagents still running. A turn that reaches the cap prints `error_max_budget_usd` with a cost at or above `5`, and then the `except` block runs, because a single-shot `query()` raises after yielding an error result.

In TypeScript (SDK v0.3.219 or later, with try/catch around the loop), the same limits are `env: { ...process.env, CLAUDE_CODE_MAX_SUBAGENT_SPAWN_DEPTH: "1", CLAUDE_CODE_MAX_CONCURRENT_SUBAGENTS: "5" }, maxBudgetUsd: 5`.